Chained `+` signs glue together the prompt for a car-wash membership app's support chat, and a forgotten separator has just fused the last word of one piece with the first word of the next. The developer wants one dependable line of assembly.

Anthropic's customer support agent guide for Claude builds its prompt from separately written Python strings and combines them with `str.join`, called on a single space:

```python
TASK_SPECIFIC_INSTRUCTIONS = " ".join(
    [
        STATIC_GREETINGS_AND_GENERAL,
        STATIC_CAR_INSURANCE,
        STATIC_ELECTRIC_CAR_INSURANCE,
        EXAMPLES,
        ADDITIONAL_GUARDRAILS,
    ]
)
```

The three `STATIC_` constants hold company and product facts for the fictional Acme Insurance, `EXAMPLES` holds sample dialogues, and `ADDITIONAL_GUARDRAILS` holds the dos and don'ts. The result is one string to use as the prompt. The car-wash developer swaps in constants for wash tiers and membership terms and keeps the `" ".join` call. Writing the parts separately also makes the prompt easier to debug, since each part can be adjusted quickly.